**`Authorization: Bearer` on the Claude API Stream Events request**

The `Authorization` header carries the credential in the Claude API example for Stream Events, the beta Managed Agents endpoint that streams a session's events. Its value is the word `Bearer` followed by the API key, taken from the `ANTHROPIC_API_KEY` shell variable. The curl argument is written with double quotes:

```bash
-H "Authorization: Bearer $ANTHROPIC_API_KEY"
```